The manual setup of a Claude Code self-hosted environment has four steps. First, create the environment on claude.ai. Second, start a runner, the process that executes sessions, from a terminal on the host. Third, return to claude.ai and verify that the runner appears. Fourth, route a session to the environment. If someone with the Owner role already created the environment and gave you its secret, begin at the second step. A self-hosted environment runs Claude Code cloud sessions on infrastructure your organization operates, and the feature is in public beta on Team and Enterprise plans.